Mireille maintains a small e-commerce backend and wants Claude to check her dependencies every week without her having to start the session. In the Claude Code Desktop app she starts a new scheduled task, but instead of the dialog a coworker described, she gets a menu with **Local** and **Cloud**.

Her repository is on her laptop, so she selects **Local**. A full-page form titled **New local routine** or **New local scheduled task** opens with four fields. **Name** must be unique across her tasks, and **Description** needs some text. **Instructions** holds what Claude should do, and the same box is where she selects the permission mode, the model and the folder the task runs in. **Schedule** sets when it runs.

If **Create** is unavailable, hovering over it shows what is still missing. Clicking **Create** opens the task's detail page. Local scheduled tasks require Claude Desktop 1.1.5368 or later.